With no access file on disk, the iMessage channel plugin for Claude Code falls back to an allowlist policy for direct messages, written `dmPolicy: "allowlist"`, and that allowlist starts with nobody on it. These defaults hold only while the file is absent. The file that stores the plugin's access policy, and that the `/imessage:configure` skill reads to report it, is `~/.claude/channels/imessage/access.json`.